Billing a Claude API request to a linked customer depends on who sends it. With Linked billing (beta), where a customer links their Claude organization to a developer's app and pays for usage there, just one account has the ability to charge those customers. It lives in the developer's Claude organization and represents no person. The developer's back end sends customer requests under that identity, which is called the app's operator service account.